Three difficulty tiers in a crossword-clue generator map to Opus, Sonnet and Haiku, and one shared version variable builds all three model names. After the developer bumped that variable from `5-5` to `5-6`, only the Haiku tier began returning errors.

Version 5.5 happens to exist in all three families, as `claude-opus-5-5`, `claude-sonnet-5-5` and `claude-haiku-5-5`. Version 5.6 exists in two, as `claude-opus-5-6` and `claude-sonnet-5-6`. No current Haiku model is numbered 5.6, so the bump produced an incorrect ID, and incorrect IDs cause Claude API errors.

Spelling out each alias removes the shared variable:

```python
TIERS = {
    "hard": "claude-opus-5-6",
    "medium": "claude-sonnet-5-6",
    "easy": "claude-haiku-5-5",
}
```

Mixing versions this way leaves the size limits equal. All five of the 5.5 and 5.6 models are Active with a 1M-token context window and 128K max output.